An engineer maintaining a sports-recap service has switched to reaching Claude through AWS. His old habit for redirecting requests to another address has no effect anymore, and he is unsure which of his other habits still hold.

With Claude Platform on AWS, the Anthropic CLI (`ant` 1.42.0 or later) differs in three ways. First, `--base-url` and `ANTHROPIC_BASE_URL` aren't used. Requests go to the AWS gateway, and its URL is overridden with `--aws-base-url` or `ANTHROPIC_AWS_BASE_URL`:

```sh
export ANTHROPIC_AWS_BASE_URL="<gateway-url>"
```

Second, the browser sign-in `ant auth login` doesn't apply, since authentication comes from the AWS default credential chain or an API key generated in the AWS Console. Third, `ant beta:worker` doesn't read the AWS settings, so he should not expect the region and workspace ID he configured to affect that command.